An app using the Zoom Video SDK on Windows should not subscribe to a screen share that it is sending itself. The Zoom plugin's `ScreenShareManager` example therefore skips such shares when the status is `ZoomVideoSDKShareStatus_Start`:

```cpp
// Don't subscribe to our own share (we're sending it)
if (isMyShare) {
    return;
}
```

The `isMyShare` flag is set in `onUserShareStatusChanged` by checking whether the sharing user `pUser` equals the local user. To obtain the local user, the example fetches the session through `sdk_->getSessionInfo()` and then calls `session->getMyself()`.